**Session cookies and session resets when Claude's request disappears**

Your server's session is where to look when Claude's request is gone by the time a person returns during sign-up from your connector, a beta feature. Two adjustments apply. A session cookie set to `SameSite=Strict` should become `SameSite=Lax`. A server that resets the session at login needs to carry the request over to the new session.